**Hourly policy refresh for Claude Code without endpoint infrastructure**

An organization on a Claude for Teams or Enterprise plan can set Claude Code policy in the claude.ai admin console and have it reach developers with nothing to deploy on endpoints. The policy is downloaded at startup, and running sessions pick up changes through an hourly refresh. This mechanism is called server-managed settings, and the admin console route to it is limited to those two plans.